Multilingual handling and bias mitigation are two success criteria that test whether Claude's ticket routing accuracy holds across customer populations. Multilingual handling measures routing accuracy in different languages and aims for a drop of no more than 5–10 percent for non-primary languages. Bias mitigation measures fairness across customer demographics. It calls for regular audits of routing decisions for potential biases, with the aim of keeping accuracy within 2–3 percent across all customer groups.